A platform engineer named Tomasz is tired of re-adding twelve servers every time his container restarts, so he attaches persistent storage to keep the list. He assumes that only the list is being saved.

With the MCP Inspector (v2) running in Docker, mounting a volume on `/home/node/.mcp-inspector` has a second effect. Secrets that would otherwise stay in memory, such as OAuth tokens and client secrets, now go to a `secrets.json` file on that volume. The file is plaintext unless a key is supplied.

Three groups can then read it: root, every member of the host's `docker` group (membership is equivalent to root), and anyone who obtains a backup, snapshot or copy of the volume. Tomasz can encrypt the file by supplying a key through `MCP_INSPECTOR_SECRET_KEY_FILE`. That covers a leaked copy when the key is high-entropy and did not leak too, but not root or the `docker` group.